**Context editing and server-side compaction as first choices**

Context editing and server-side compaction are the two Claude API features to prefer when a conversation grows too long on a model with preserved thinking, such as Claude Fable 5.2 or Claude Haiku 5.5. Preserved thinking checks each thinking block against the conversation as the client sent it, so the API's own threshold compaction and context editing never count as edits. Server-side compaction also accepts an `instructions` parameter, which takes the developer's own summarization prompt.